So that later NDA reviews stay consistent, an answer a user gives about an uncovered term is saved to the commercial-legal plugin's CLAUDE.md config and applied to the triage in progress. The question arises when `NDA triage positions` is missing from the playbook or says nothing about a term that appears, for example a survival period, a residuals clause, or a one-way NDA with the company as receiver. Claude asks for the team's default: when GREEN, when YELLOW, when RED. The `nda-review` skill in Anthropic's claude-for-legal repository prescribes this procedure.